**First upload into a brand-new marketplace**

A publishing pipeline that targets a freshly created, still empty marketplace cannot learn the marketplace's ID from any plugin, because there is none yet. In a Claude Enterprise organization the Plugins API solves this with the marketplace list, `GET /v1/organizations/plugin_marketplaces`, which includes empty marketplaces. The ID found there also serves for filtering the plugin list. Expect one absence: until a first item has been created in the library marketplace, through claude.ai or the API, that marketplace is not listed.